**I thought API versions only mattered to people writing raw HTTP calls. Since a typed library builds my requests in Rust, does versioning still apply to me?**

Yes, it applies. Every request to the Claude API uses an API version, and calls made through the Anthropic Rust SDK (the `anthropic` crate, in beta) are included. Consider an ordinary call:

```rust
let client = Client::from_env()?;
let message = client.messages().create(params).await?;
```

Nothing in those two lines names a version, yet the request still uses one, because the SDK sends it for you. The currently documented version of the SDK sends `2026-10-21`. The library hides the value from your everyday code, but the request isn't unversioned.